A ferry operator's developer answers the same two questions every week: what is Claude set to do in a given Slack channel, and who decided it? She has been comparing channel, workspace and organization values by hand.

The Claude Tag API, a beta for Claude Enterprise organizations only, answers both in one channel read when `include_inherited` is `true`. The `settings` object holds the value that applies. The `sources` object says, per setting, which of four places supplied it: the channel, its workspace, the Slack defaults (organization-wide values set in claude.ai), or the built-in value. An excerpt:

```json
{
  "settings": { "instructions": "Be brief.", "reply_mode": null },
  "sources": {
    "instructions": [{ "type": "slack_default" }],
    "reply_mode": { "type": "default" }
  }
}
```

Here the Slack defaults wrote the instructions, and no level set the reply mode. In a channel shared across Enterprise Grid workspaces, Claude might use only the Slack defaults, whatever the response says.